In the `/matter-intake` skill of Anthropic's litigation-legal plugin (claude-for-legal repository), the conflicts statuses `cleared` and `pending` both let the intake continue, on different terms. With `cleared`, the intake simply proceeds. With `pending`, it proceeds while the outstanding conflicts are flagged prominently in `matter.md`, the matter's narrative file, and in its log row. They then surface again on every `/matter-update` and in `/portfolio-status` until resolved.